**We call `message.type()` on Managed Agents events all over our Java code. After moving to Anthropic's Java SDK v3, do we have to rewrite our union handling too?**

Your union handling can stay. A union's `is*()` and `as*()` methods and its visitor are unchanged in v3, and they remain the way to distinguish variants.

The direct reads need editing. On beta classes whose required `type` has only one possible value, v3 (Claude API version 2026-10-21) removes `type()`. Call `_type()`, which returns a `com.anthropic.core.JsonValue`, and compare it with a `JsonValue` made from the string:

```java
// Before
if (message.type().equals(BetaManagedAgentsAgentMessageEvent.Type.AGENT_MESSAGE)) {}

// After
if (message._type().equals(JsonValue.from("agent.message"))) {}
```